**Q: Which parts of the command-development skill does its README still call unfinished?**

The README for this skill, which belongs to Anthropic's plugin-dev toolkit and covers Claude Code slash commands, lists four enhancements as remaining and in progress:

- **Advanced workflows**: multi-step command sequences
- **Testing strategies**: how to test commands effectively
- **Documentation patterns**: best practices for documenting commands
- **Marketplace considerations**: publishing and distribution

These sit beside three enhancements that the README marks as completed, namely plugin command patterns, integration patterns and validation patterns. The README is at `plugins/plugin-dev/skills/command-development/README.md` in the anthropics/claude-plugins-official repository.